**I'm new to AI coding tools. Do I have to break a big job into tiny steps myself before giving it to Claude Code, and is it only good for quick tasks?**

According to Anthropic's product page, Claude Code does the planning itself: it builds the plan for the task you hand over. It also asks clarifying questions, so you can expect to answer some along the way. As for size, quick tasks are only part of what Anthropic describes. The company's wording is that Claude Code, its coding product, "builds the plan, asks clarifying questions, and handles work that runs for hours or days."